# Worked example: splitting a revenue variance into price and volume

The `variance-analysis` skill in the finance plugin of Anthropic's anthropics/knowledge-work-plugins repository calls price/volume "the most fundamental variance decomposition." It applies to revenue, cost of goods and any metric that can be written as Price x Volume.

```
Total Variance = Actual - Budget (or Prior)

Volume Effect  = (Actual Volume - Budget Volume) x Budget Price
Price Effect   = (Actual Price - Budget Price) x Actual Volume
Mix Effect     = Residual (interaction term), or allocated proportionally
```

The skill's own example starts from a budget of 10,000 units at $50 ($500,000) and an actual result of 11,000 units at $48 ($528,000).

**Step 1: total variance.** $528,000 minus $500,000 gives +$28,000, which is favorable.

**Step 2: volume effect.** The extra 1,000 units, valued at the budget price of $50, add +$50,000.

**Step 3: price effect.** The $2 drop in price, applied to the actual 11,000 units, costs -$22,000.

**Step 4: verification.** The two effects net to +$28,000. The check Volume Effect + Price Effect = Total Variance holds when mix is embedded in the price and volume terms.

**Step 5: materiality.** For actual vs budget, the skill recommends a 10% threshold. (Its other figures are 15% against a prior period, 5% against forecast and 20% month over month.) Here $28,000 on $500,000 is 5.6%, under 10%. Investigation is triggered when either the percentage or the organization-specific dollar threshold is exceeded, so the dollar test still has to be run.

The skill does not provide financial advice, and it says that results like these should be reviewed by qualified financial professionals before use in reporting.